Step 1 of the `/claude-for-msft-365-install:setup` wizard asks whether the admin already runs an LLM gateway (LiteLLM, Portkey, Kong, etc.). The wizard puts this first because it is "the thing admins get wrong." A yes means the `gateway` path, even if the gateway routes to Vertex or Bedrock under the hood, since the Claude Office add-in talks to the gateway and not to Google or AWS. A no means `vertex` or `bedrock`, picked by where the organization's infrastructure lives, and the add-in then authenticates directly to that cloud provider.